**Someone mentioned a "20-block lookback" in Claude prompt caching. How could that hurt a tool-heavy agent whose history never changes?**

The lookback window limits how far back a request can find the previous cache entry. If a single turn appends more than 20 positions, that entry gets pushed out of the window. Every such request then rewrites the whole conversation to cache, even with byte-identical payloads, and `cache_creation_input_tokens` lands near the full conversation size.

Count positions carefully, because a run of parallel tool calls collapses to one position. Many parallel calls alone therefore don't trigger the problem. Neither payload diffing nor cache diagnostics shows anything in this case, so you have to spot it from the shape of the turn.